**Our IT team deployed a managed settings file to every laptop. Will it cover cloud sessions that people start from Claude Desktop?**

It won't. A cloud session is launched from Claude Desktop's Code tab but runs on an Anthropic-managed VM, so managed settings files deployed to devices don't reach it. What a cloud session does receive is server-managed settings, which administrators push remotely through the admin console. To govern cloud sessions, set your keys there.

Sessions routed to a self-hosted environment are a special case: they also read the managed settings file in the runner image, subject to how Claude Code combines managed sources. Team and Enterprise organizations can also enable or disable cloud sessions altogether with the **Cloud sessions** control in the admin settings console.